**I'd like to add a chat assistant to my Blazor app. I assumed a DevExpress skill from the Claude marketplace wouldn't deal with OpenAI or Ollama. Am I wrong?**

That assumption is mistaken. The `devexpress-blazor-ai-chat` skill, part of the DevExpress Blazor Components plugin in the Claude marketplace, is meant for integrating providers such as OpenAI, Azure OpenAI and Ollama. The skill generates and configures DevExpress Blazor AI Chat, the `DxAIChat` component, which is an AI-powered chat UI for Blazor apps. Building conversational assistants is one of its stated uses, so your chat assistant fits its purpose.